**Impel's training gap: when engineering outpaces sales enablement**

Impel builds vertical AI solutions for automotive dealers and OEMs, among them digital voice assistants that field dealership calls. Anthropic's customer case study lists it as a medium-sized North American automotive company with nearly 500 employees, of whom more than 150 are customer-facing reps.

The case study traces Impel's training problem to its own success. After the product and engineering teams adopted Claude Code and became, in the team's words, "10x engineers," features shipped faster than those 150-plus reps could learn to sell and support them.

Ramp time, meaning the time a rep needs to get comfortable with a new product, ran 3 to 6 months and sometimes more. During that period, reps pulled solutions engineers and sales leaders into conversations they could not yet carry alone. The available ways to practice both had drawbacks. Roleplay in small groups of colleagues felt inauthentic, and practicing on live dealers put real relationships at risk. Britt DeJohn, SVP of Operations, put the underlying view this way: "People only really learn when they go and do the thing."

Impel's answer was a dealer roleplay agent, which lets reps rehearse hard dealer conversations in advance and is meant to encode the in-the-room judgment that veteran reps have developed. Every dealer-facing call at Impel is recorded, and Claude analyzed more than 150 thousand Gong calls together with the company's entire Salesforce instance to build the training. Chief of Staff Benjy Kest described that as "an amount of data that no team of even 20 humans could reasonably get through in two months."